Marcus leads a platform team that already runs an MCP server for its internal ticketing system. He has been emailing engineers a folder of triage instructions and templates, and he would prefer that the server supply them.

MCP servers can provide skills to Claude Code, so the triage procedure can come from the server as a skill. When such a skill has supporting files, like Marcus's templates, Claude reads them from the server as MCP resources.

Version matters here. Using skills from an MCP server requires Claude Code v2.1.331 or later. Skills that come from claude.ai connectors have a higher minimum, v2.1.347 or later. Marcus should confirm each engineer's version against the route they use. He should also expect fewer features than a local skill has: `!` commands and `@` file references, for example, can't be used in an MCP skill.